Museum staff use a research agent to draft background notes for exhibits, and the developer wants each note to arrive sooner and cost less. Two prompt changes fit: a sentence at the end of the task saying that time matters, and an elapsed-time clock like `[elapsed 252s]` added before every request.

Anthropic measured the pair on DRACO, a deep-research benchmark of 100 tasks across 10 domains, scored from 0 to 100 against expert-written rubrics. The agent was a single Claude Opus 5.5 at `medium` effort, the model's default, on the Claude API. On the typical task, time fell 47% and cost fell 60%. Average cost per task dropped from $1.13 USD to $0.44 USD.

Quality moved too: the score was 4.1 points lower, with a 95% interval of 2.9 to 5.2 lower. An Anthropic-internal safety check probably made the time savings look slightly larger.